**True or false: five statements about self-hosted sandboxes in Claude Managed Agents**

Test each statement against how Claude Managed Agents (beta) divides security work. A self-hosted sandbox is where tools run on your infrastructure, and the worker is your process that serves sessions there.

**"Anthropic will know when my environment service key is stolen."** False. Anthropic can detect usage patterns that look anomalous. It cannot know that `ANTHROPIC_ENVIRONMENT_KEY`, the key that authorizes polling the work queue and submitting results, was compromised.

**"A malicious package baked into my sandbox image goes unnoticed on Anthropic's side."** True. Anthropic examines neither your image nor your runtime, so it has no means of detecting a supply-chain compromise in the image.

**"A permission policy on a custom tool also keeps the agent's shell commands away from that tool's credentials."** False. The policy decides whether the model's call to the tool runs. A `bash` command that the agent runs is code on the worker's host, and the policy does not stop it from reaching the code or credentials of a custom tool on that host directly.

**"Two workspaces in one Google Cloud project keep two untrusted workloads apart."** False on Claude Models on Google Cloud (Anthropic managed). Extra workspaces within a project place no limit on what the worker can reach, because its IAM role spans all of them. Untrusted workloads belong in separate projects.

**"Conversation content that my worker has received is mine to retain or delete."** True. Delivery to the worker takes session content outside Anthropic's data lifecycle controls, and Anthropic cannot enforce retention in your environment.